**Why the Zoom Windows SDK rejects a token**

Typically after 24-48 hours, a Zoom Meeting SDK JSON Web Token (JWT) expires, and that is one of four reasons the Zoom plugin gives for a rejected token. The others are malformed content, generation for a different app, and generation with the wrong SDK Key/Secret. The plugin advises confirming the "eyJ" prefix and two dots, making sure the SDK credentials match, and getting a new token from the Zoom Marketplace. The result code for this failure is 3, `AUTHRET_JWTTOKENWRONG`.